A newly hired deputy general counsel at a logistics company finishes a long setup conversation with Claude and wonders where all her answers went, and whether a threshold she gave too quickly is now locked in. The cold-start-interview skill of the litigation-legal plugin, in Anthropic's claude-for-legal GitHub repository, addresses this in its closing step. It tells Claude to say that the practice profile, the file recording her risk calibration and house style, lives here:

```
~/.claude/plugins/config/claude-for-legal/litigation-legal/CLAUDE.md
```

The closing note describes it as "a plain text file you can read and edit directly" and adds that "Anything you answered can be changed." She can open the file in a text editor, read what was captured, and correct the threshold herself.